Staying alert to security issues without blocking on nits is the explicit instruction Deepgram gives its code reviewer, which is Claude. The reviews follow rubrics that capture each project's place in its lifecycle. For ambient briefings and for recalling standups, the speech-AI company also uses Claude, which runs inside Deepgram's Slack workspace.